`max_tokens` in `message.stop_reason` has two meanings for the beta tool runner in the Claude TypeScript SDK, and the turn's content decides which applies. With a `tool_use` block present, the tool input was cut off, so the application throws an error that its retry logic does not retry. On a plain text answer, the loop ends and the runner returns the truncated text as the final message.

```typescript
class TruncatedToolInput extends Error {}

const hasToolUse = message.content.some((b) => b.type === "tool_use");
if (hasToolUse && message.stop_reason !== "tool_use" && message.stop_reason !== "pause_turn") {
  throw new TruncatedToolInput(`tool input cut off by ${message.stop_reason}`);
}
// max_tokens on text only: no throw
```